Players in a text adventure game notice a pause before the narrator begins to speak, and the pause has grown as the developer added lore to the prompt. The delay is time to first token (TTFT), the gap between sending a Claude API request and receiving the start of the reply.

Every uncached input token adds to TTFT, and it does so on every call that sends it. Lore resent uncached with each player move is paid for in waiting time on each move. Two routes follow. The developer can give Claude less to read by removing lore that the game never uses. The developer can also apply prompt caching, placing static lore ahead of whatever varies, because a cache read skips reprocessing that prefix. Both routes change the prompt, so the narration should be checked on an eval.